Which npm package gives TypeScript code access to the Claude API? The name to look for is `@anthropic-ai/sdk`, scoped under `@anthropic-ai`. The same string appears twice in a working setup: first on the command line, where `npm install @anthropic-ai/sdk` fetches the SDK, and then in code, where the import statement names it as the origin of `Anthropic`.

```typescript
import Anthropic from "@anthropic-ai/sdk";
```